**The two-part procedure for adding an MCP server to a Claude Enterprise tunnel**

Adding an MCP server to a running tunnel in Claude Enterprise has a network half and a claude.ai half. The network half is a route, an entry in the tunnel stack that maps a name to the server's internal URL. The claude.ai half is a custom connector, created by someone with the Owner or Primary Owner role. A server that was given a route earlier and still lacks a connector needs just the second half.